**What does the Claude SDK give me for inspecting models? I need two things: details for one model, and the whole catalog.**

The Models API covers both, with one call each. `client.models.retrieve("<model-id>")` takes a model ID and returns the metadata for that single model. `client.models.list()` returns all models. In Python:

```python
m = client.models.retrieve("claude-opus-4-8")
print(m.display_name)   # "Claude Opus 4.8"

for model in client.models.list():
    print(model.id)
```

Reach for `retrieve` when the exact ID is already known and for `list` when you are browsing or filtering. The TypeScript SDK names its methods the same way, so `models.retrieve` and `models.list` carry over if part of your stack is TypeScript. Pass `retrieve` an exact ID, since incorrect IDs cause API errors.